A price-monitoring service set up a recurring agent job months ago with no spending limit. Finance now wants every run capped at $5, and the developer expects to rebuild the job from scratch.

No rebuild is needed in Claude Managed Agents (beta). The recurring job is a deployment, which fires sessions on a schedule, and its `budget` is copied onto each session it fires. The cap therefore belongs to each run:

```json
"budget": {
  "type": "limit",
  "max_list_cost": { "amount": "500", "currency": "USD" }
}
```

The amount is in cents, so `"500"` is $5.

Deployments and sessions follow different rules here. A session's budget must be set at creation and can later be changed or removed, but never added. A deployment's budget can be added where none exists, and it can be re-added after being cleared. The Python and TypeScript SDKs update deployments with `client.beta.deployments.update`.